`IClosedCaptionController` provides closed captions and live transcription in the Zoom Meeting SDK; code gets it with `GetMeetingClosedCaptionController()`. `IMeetingInterpretationController`, from `GetMeetingInterpretationController()`, deals with language interpretation channels. `IMeetingSignInterpretationController`, from `GetMeetingSignInterpretationController()`, deals with sign language interpretation. The Zoom plugin's singleton hierarchy guide puts all three in its Windows-only table, so they are not among the cross-platform controllers.